After moving from Georgia to Oregon over the summer, a middle school English teacher has to plan against standards she has never taught. She wonders whether an AI assistant could work from her new state's expectations instead of generic ones. In Claude for Teachers, Anthropic's free offering for US K-12 educators and districts, she can connect to Learning Commons. That connection gives Claude access to academic standards across all 50 states, so both her old and new states are covered, and it grounds lesson plans in evidence-based curricula. Connectors to evidence-based curriculum, including Learning Commons, are part of the free plan for verified US K-12 teachers. Once Claude drafts a lesson, she reviews it, adjusts it and decides what is right for her class.